**Claude Haiku 5.5, Sonnet 5.5, Opus 5.5 and Fable 5.2 in cost order**

Claude Haiku 5.5, Claude Sonnet 5.5, Claude Opus 5.5 and Claude Fable 5.2 are the newest models in Anthropic's cost measurements for Claude Platform, listed here from lowest to highest in both cost and capability. Claude Fable 5.2 is the frontier model at the top. Claude Haiku 5.5, at the low end, is the one to try first when the work is high in volume and its outputs can be checked.